**I keep seeing Bradley Axen's name next to Block in a Claude customer interview. Block is the company behind Square and Cash App, right? And what does his team do there?**

That's right. Block builds tools that help businesses and individuals participate in the economy, and two of them are Square, for sellers, and Cash App, for consumers. As of Anthropic's October 2026 interview with him, Bradley Axen was Block's Head of AI Capabilities. His team's work has two sides. It builds end-to-end AI products of its own, among them Buzz, an open-source workspace for human-agent teams. It also partners with the Square and Cash App teams to build customer-facing AI features.